Before a job interview, Devon rehearses answers aloud with Claude on his phone. He has been talking very slowly, leaving long gaps, and waiting politely while Claude finishes a reply he no longer needs. None of that is necessary in Claude's voice mode, the feature for spoken two-way conversations. Claude is designed to follow natural speech patterns, so Devon can talk at his normal pace without artificial pauses. When Claude heads in the wrong direction, he only has to start talking, and Claude will stop and listen. One habit is worth adding: when Devon has a question with several parts, such as asking about salary, team size and remote work together, it can help to put the parts to Claude one at a time instead of all at once.